**Q: What belongs in the prompt I send to the model that's judging my outputs?**

That prompt is the grading prompt of a model grader, an AI model that scores another response during prompt evaluation. Claude Academy's course on Claude with Google Cloud's Vertex AI says it should be comprehensive and contain four things:

1. A clear role definition for the grader
2. The original task
3. The AI-generated solution to evaluate
4. Specific output format requirements

The course's Python example covers the first three in its opening lines, where `test_case["task"]` and `output` are filled in by an f-string:

```text
You are an expert code reviewer. Evaluate this AI-generated solution.

Task: {test_case["task"]}
Solution: {output}
```

It then sets the format by requesting a structured JSON object with "strengths", "weaknesses", "reasoning" and "score".